Autosheet, the Claude marketplace plugin for Google Sheets work, is built by Talarian. Talarian is the team behind GPT for Sheets – Autosheet, which has 7M+ installs on the Google Workspace Marketplace according to the plugin's listing. The listing also states that new Autosheet accounts start with free trial credits.